A string beginning with `clid_` at the top of an app's Claude Console page is a public value: that app's client ID. Anthropic ties it to the location in the product where browsers land once customers have approved, an address that has to comply with the redirect URI rules. The record joining that redirect URI to the identifier is the product's registration with Anthropic, the OAuth app created for Linked billing, a feature currently in beta.